A fresh sign-in prompt in Claude Desktop on 3P can follow events such as a user's sessions being revoked in Microsoft Entra or a device losing its compliant status. In deployments that use brokered sign-in on Windows or macOS, the app asks the user to authenticate again once silent renewal is no longer possible. The component that performs that renewal is the OS identity broker, which holds the credential.